While filling in an access request form, a developer at a solar installer hits the field "permissions needed." Her cleanup tool lists the company's Claude add-ons, removes retired ones, and occasionally changes who can use one.

The tool calls the Plugins API for Claude Enterprise organizations, with an Enterprise Admin API key. Permissions on that key are called scopes, and the HTTP method of each endpoint shows which one it accepts:

| Task | Call | Scope accepted |
| --- | --- | --- |
| List plugins | `GET /v1/organizations/plugins` | `read:plugins` |
| Remove a plugin | `DELETE /v1/organizations/plugins/{plugin_id}` | `write:plugins` |
| Change access | `POST /v1/organizations/plugins/{plugin_id}/installation_settings/{target}` | `write:plugins` |

She asks for both scopes. The method rule is not exclusive: some endpoints accept other scopes too, and two further scopes also allow reads. Marketplace validation, for example, is a `POST` call that `read:plugins` also grants.